`OfEnabled` is the variant of `anthropic.BetaManagedAgentsSessionAsyncToolsParamsUnion` that enables async tools for a Claude Managed Agents session in the Go SDK (beta). It is set to a pointer to an empty struct, `&anthropic.BetaManagedAgentsSessionAsyncToolsEnabledParams{}`. The resulting union is the value of the `AsyncTools` field in the parameters sent when the session is created, and the setting applies to that session.

```go
AsyncTools: anthropic.BetaManagedAgentsSessionAsyncToolsParamsUnion{
    OfEnabled: &anthropic.BetaManagedAgentsSessionAsyncToolsEnabledParams{},
},
```